**`audience` on the rule and on the `serviceAccountToken` projection**

`audience` should always be required on a Kubernetes Workload Identity Federation rule for the Claude API, and the pod's `serviceAccountToken` projection, which writes the JWT that the pod exchanges, should carry the identical value. Anthropic then rejects default-audience tokens. The rule's `match` block and the pod's projection look like this:

```json
{
  "subject_prefix": "system:serviceaccount:inference:inference-worker",
  "audience": "https://api.anthropic.com"
}
```

```yaml
- serviceAccountToken:
    audience: https://api.anthropic.com
    expirationSeconds: 600
    path: token
```